Organizations that want to work with Claude securely while drawing on their own internal knowledge were the audience for an Anthropic announcement dated September 10, 2024. Anthropic's reasoning was that teams with more context do better work. The plan it introduced that day for this purpose is called Claude Enterprise, and the route to getting started that Anthropic gave was to contact its sales team.